**The `server` attribute for built-in connectors**

`server` tells Claude Desktop on 3P (third-party) which bundled connector a `managedMcpServers` entry turns on. Values include `microsoft365` and `websearch`, the latter shown as **Web search** in the in-app configuration window. Each built-in server comes with its own fields. One of them, the OAuth app `clientId`, is optional for GitHub, where people can connect using their GitHub CLI sign-in instead.